If a create-session request for a Managed Agents agent on Amazon Bedrock names no IAM role, the session can take the role stored on the agent. A request is free to name a different role, so the stored one places no limit on sessions, and it should not be confused with the sandbox's execution role. The Anthropic Terraform provider reports it as `execution_identity`, the object `{"type": "aws_role", "role_arn": "<role ARN>"}`, on the `anthropic_beta_bedrock_agent` data source.

```hcl
data "anthropic_beta_bedrock_agent" "lookup" {
  agent_id = "<agent ID>"
}

output "session_role" {
  value = data.anthropic_beta_bedrock_agent.lookup.execution_identity.aws_role.role_arn
}
```